Every demo of a sales-call coaching product leaves behind a practice run with the agent. After a trade show, the developer has dozens of them and wants a Java routine that removes each run once the demo ends.

Each of those runs is a session in Claude Managed Agents, the beta feature that the Anthropic Java SDK reaches through `client.beta()`. A session is created from a stored agent ID and an environment ID, and it is removed with a single call that takes the session's own ID:

```java
client.beta().sessions().delete(session.id());
```

Her cleanup routine keeps each `session.id()` from the moment of creation and passes it to `sessions().delete(...)` when the demo wraps up. The agent is meant to be created once and reused, so its stored ID stays in her configuration for the next demo. Environments have their own separate call, `client.beta().environments().delete(...)`.